The `/v1/models` endpoint is what Claude Code queries on an Anthropic Messages format gateway during model discovery, the startup step that adds gateway models to the `/model` picker. Claude Code treats any redirect on this request as a failure, so that the credential can't leak to a redirect target. Even an `http` to `https` redirect counts, and the failure is silent. Serve the endpoint directly at the configured base URL.